The help-desk agent at a small museum gets a question every twenty minutes or so. Its developer marked the tool list for reuse, yet the savings she saw during rapid testing have vanished in daily use.

The gap between requests explains it. With prompt caching in the Claude API, the stored prefix (the part of the request up to the cache point) lasts five minutes by default, and each use renews it. Quick test requests kept it alive, while twenty-minute gaps let it lapse.

For requests further apart, she adds `"ttl": "1h"` to `cache_control` to keep the prefix for an hour. In Python, on the last tool in her list:

```python
TOOLS[-1]["cache_control"] = {"type": "ephemeral", "ttl": "1h"}
```

The longer lifetime has a price: writing a one-hour cache costs twice the normal input price.